A backend lead has nine open pull requests for an authentication rewrite, and some cannot merge until others do. Before each standup she clicks through GitHub to see which checks failed and which review comments are still waiting.

For PR-driven software projects like hers, the Project Artifact plugin gathers this onto its status page. It automatically sequences the pull requests to show dependency order, so the page makes clear which come before which. It also pulls three kinds of live information: PR status, CI check results, and unresolved review threads. That data comes via the gh CLI, the command-line tool for GitHub, which is optional for the plugin overall but recommended for GitHub-based projects.